Python isn't installed on the laptop a developer borrowed at a brewery, and she would rather not write a Dockerfile for a ten-line test server. All she needs is something for Claude to call while she evaluates access to a private fermentation log.

The quickstart for MCP tunnels on Claude Platform, a research-preview way to connect Claude to private MCP servers, runs its sample straight from a stock image. In `docker-compose.yaml`, the service is named `hello-mcp`:

```yaml
hello-mcp:
  image: python:3.13-slim
  working_dir: /app
  volumes:
    - ./hello_server.py:/app/hello_server.py:ro
  command: sh -c "pip install --quiet mcp && python hello_server.py"
  restart: unless-stopped
```

The script `hello_server.py`, a Python MCP server with one `hello` tool listening on port 9000, is mounted read-only into `/app`, which is also the working directory. The start command first installs the `mcp` package with pip and then launches the script.